A team running a recipe-recommendation app on Claude Platform has been told to shrink its AI bill, and the product lead worries that every cut will make the suggestions worse. Some cuts carry that risk and some do not, so the first job is sorting them.

Free wins lower spend without touching quality. They are prompt caching, token hygiene (trimming tokens that the task does not need), a prompt audit against the model currently in use, and batch processing. Tradeoffs exchange cost for intelligence: model choice, effort, output caps and session budgets, an elapsed-time clock, and multimodel architectures.

Picture cost and intelligence as a frontier where one buys the other. Free wins move the recipe app toward that frontier, and only tradeoffs move it along the frontier. The team can take the free wins without a quality debate. A workspace spend limit serves as the backstop for both kinds of lever.